"How Cresta turned CX expertise into an agent builder on the Claude Agent SDK" is an Anthropic article dated October 5, 2026, about Conductor, Cresta's meta-agent, meaning an agent that builds other agents. It presented Cresta's approach as a useful reference point for any team whose product deploys custom agents faster than its engineers can hand-build them. The lesson it drew was that, with agents or meta-agents, the work after the initial build is often the hardest part.